**Where Claude Code looks up plugins and their locations**

Most Claude Code plugins, which are bundles of components such as skills, agents, hooks, and MCP servers, are found through a catalog and not through a hosted store. The catalog is a JSON file that names the plugins on offer and records where each can be fetched. Its path is `.claude-plugin/marketplace.json`, and the repository or directory holding it is called a plugin marketplace.